Preparing a slide for a design review, a structural biologist lines up surface hydrophobicity numbers for her candidates next to those of approved drugs. A colleague asks whether the two columns were obtained the same way.

They may well differ, and the Binder Gauntlet back-tests page (binder-gauntlet/backtests.md) says to make that visible. Its procedure is to run Part B of the `binder-gauntlet` skill, the "developability profile", on both the reference proteins and the designs, then report the ranges side by side, stating which structure columns are predicted and which are experimental.

The label matters because, in the page's own comparison, a design's surface numbers come from a predicted complex while the references' numbers come from experimental ones.